**Moving workloads from the Claude API to Amazon Bedrock next sprint. Should open conversations be restarted, or stripped of their thinking first?**

Neither. With preserved thinking, on models such as Claude Opus 5.6 and Claude Sonnet 5.5, a move to another cloud platform or account behaves like a model switch, so continue sending the full history with its thinking blocks in place. Blocks from account-bound models, including those two, are dropped unbilled outside the producing or a linked account. Watch for two more cases. In Claude Code and the Claude Agent SDK, a conversation that comes from another organization can get a 403 error. The API can also drop thinking blocks that come from an account that isn't in good standing.